A DoubleVerify (DV) data tool may require a `program_id` argument, which means the PIAM program for the current chat has to be established. In the Beta DoubleVerify plugin for Claude, this is handled by calling `list-my-programs` and then confirming the program with the user. The skill that carries out these steps, whenever such an argument is required, is dv-program-context.